# Design note: listing a multi-tenant MCP server in Anthropic's connector directory

## Context

The service gives each customer its own MCP server hostname in this form:

```text
{tenant}.mcp.example.com
```

The team wants customers to find the connector inside Claude. That requires a directory connector, an MCP server listed in Anthropic's directory after review.

## Decision

The team will submit one directory listing with a URL pattern, which is the arrangement intended for servers whose URL varies per tenant. The single listing covers every tenant, and each user enters their own URL when connecting.

## Constraints that come with a URL pattern

**The Verified label gates publication.** A listing with a URL pattern can't be published until it has the **Verified** label, so the launch date depends on that label.

**Authentication choices narrow.** Servers with per-customer URLs have limited authentication options. The team can't assume that every authentication type offered to directory connectors is open to this listing, and it should confirm that its intended method is permitted for per-customer URLs before submitting.

**File transfers are excluded.** File transfers are a feature for directory listings that meet the requirements, where the feature is available. A listing with a URL pattern doesn't get it: Claude doesn't transfer files for such a listing. No workflow in this connector may depend on file transfers.

## Alternative considered

Tenants could add their hostnames as custom connectors, which a user or an organization Owner adds to Claude by entering a URL. That route involves no Anthropic review, but it has no browse, search or Suggested Connectors discovery, and it offers neither file transfers nor Anthropic-held client credentials. Because discovery inside Claude is the goal, the URL-pattern listing was chosen.